How long does data that failed to reach an S3 bucket survive? On Claude Platform, Anthropic deletes it about 72 hours after the request was sent, but on every other platform deletion can come as soon as about a day after the request. Anthropic does retry the write, though only for a limited time. These figures cover Sealed Safety Data (prompts, responses, and model reasoning encrypted in Anthropic's format) sent to Amazon S3 under the Enterprise Frontier Safeguards beta.